**Why the structured output loop needs `try`/`except` or `try`/`catch`**

Skipping error messages inside the loop isn't enough to keep a Claude Agent SDK program from failing, because an exception follows the error result. In Python it is raised and handled with `try`/`except` around the `async for` loop, as below; in TypeScript it is thrown and handled with `try`/`catch` around `for await`. This is how single-shot `query()` calls behave after yielding an error result, for example `error_max_structured_output_retries` in a run that asked for schema-validated JSON.

```python
import asyncio
from claude_agent_sdk import query, ClaudeAgentOptions, ResultMessage

schema = {
    "type": "object",
    "properties": {"company_name": {"type": "string"}},
    "required": ["company_name"],
}


async def main():
    try:
        async for message in query(
            prompt="Research Anthropic and provide key company information",
            options=ClaudeAgentOptions(
                output_format={"type": "json_schema", "schema": schema}
            ),
        ):
            if (
                isinstance(message, ResultMessage)
                and not message.is_error
                and message.structured_output
            ):
                print(message.structured_output)
    except Exception as error:
        print(f"Session ended with an error: {error}")


asyncio.run(main())
```